# The Session Lifecycle in Claude Managed Agents for Amazon Bedrock

The beta Claude Managed Agents API for Amazon Bedrock manages sessions through six operations. A session is created from an agent and has a sandbox, which can be given resources. Two operations act on the collection of sessions, and four act on one session identified by `session_id`.

```
POST   /anthropic/v1/sessions                        Create Session
GET    /anthropic/v1/sessions                        List Sessions
GET    /anthropic/v1/sessions/{session_id}           Get Session
POST   /anthropic/v1/sessions/{session_id}           Update Session
DELETE /anthropic/v1/sessions/{session_id}           Delete Session
POST   /anthropic/v1/sessions/{session_id}/archive   Archive Session
```

On the collection path, the HTTP method decides the action: POST creates a session and GET lists sessions. The single-session path carries three actions, with GET for retrieval, POST for updates and DELETE for deletion. Archiving is a separate operation from deletion and has its own path, which ends in `/archive` and takes a POST.

Two types describe what happens at the moment of creation. The first is `BetaManagedAgentsBedrockSessionAgent`, the resolved `agent` definition for a session. It is a snapshot of the agent taken at session creation time.

The second is `BetaManagedAgentsBedrockSessionInitialEventParams`, which describes an event sent to the session immediately after it is created. Its definition has a single member:

```
BetaManagedAgentsBedrockSessionInitialEventParams = BetaManagedAgentsBedrockUserMessageEventParams
```

An initial event on Amazon Bedrock therefore has the shape of the user message event parameters.